The eval-driven search and the no-eval checklist are two procedures for reducing the cost of a Claude-powered app, and the presence of an eval decides between them. The search assumes an eval exists to measure quality against, and it aims for lower cost at equal-or-better quality. The checklist serves apps that lack one. Its levers run in this order: caching, input trim, agent-loop hygiene, output, batch, effort, and model last.